**PostToolUse hooks in Cowork cloud sessions**

PostToolUse hooks lost two abilities in Cowork cloud sessions with Claude Code 2.1.321. Such a hook can no longer replace the answer to AskUserQuestion, and it can no longer replace the plan in ExitPlanMode's result. In both cases Claude reads the originals. The changelog states this change for Cowork cloud sessions specifically.